Teachers report two kinds of miss from a quiz-bank validator that already uses parallel helpers: some flagged errors turn out to be wrong, and some real errors go unflagged. More helpers alone would not target either problem.

Anthropic's orchestration mode example for the Claude API, a session-level switch for subagent fan-out, names three quality patterns in its Workflow tool description for the model to reach for:

- **Verification wave:** a second wave of agents checks the first wave's findings.
- **Completeness critic:** one agent hunts for what the others missed.
- **Multiphase sequencing:** understand, design, implement and review run as separate workflow calls, with results read between phases.

The first pattern speaks to false flags and the second to overlooked errors. The developer adds these descriptions to the validator's own orchestration tool. Extra subagent conversations raise token usage, so reserve them for banks that warrant it.